**Countersignatory plugin for Claude: which tools?**

There are five. `countersignatory_quote` prices a task. `countersignatory_place_order` creates an unpaid order and returns the payment options. `countersignatory_get_order` returns an order's status and its answer. `countersignatory_spot_index` shows the going rate for every market. `countersignatory_register_interest` records demand for markets that are not yet live. Countersignatory is an exchange where an agent buys a bounded human judgment at a published price, and the first three tools cover the buying sequence: quote the task, place the order, then fetch the result once a responder has answered. The spot index and interest tools sit outside that sequence.